**Checking a Databricks setup without changing it**

To confirm that the Databricks CLI, its profiles and its authentication are in order, the Databricks plugin for Claude offers a health check that only reads. Auth validity is tested with a single API call. Compute and recent job failures are left out by default and are examined only when the `full` argument is passed, as in:

```
/doctor full
```

The command that runs this check is `/doctor`.